# Recipe: desktop and browser control in one request (Python)

A Claude Messages API request may declare the computer use and browser use client toolsets together. Each entry supplies a fixed set of member tools that your application executes.

**1. Declare each toolset once.**

```python
tools = [
    {"type": "computer_toolset_20260801"},
    {
        "type": "browser_toolset_20260801",
        "configs": {"javascript_exec": {"enabled": True}},
        "cache_control": {"type": "ephemeral"},
    },
]
```

Keying `configs` by `javascript_exec` turns that member on. The `cache_control` marker is set on the entry and not on a member. A second copy of either toolset returns an `invalid_request_error`.

**2. Check your custom tool names.** With these entries present, no other tool may be called `computer` or `browser`.

**3. Route on two fields.** In a member's `tool_use` block, `name` is the member and `toolset_name` is `computer` or `browser`. Both toolsets have a `screenshot`, and a custom tool might share a member's name, so `name` alone is ambiguous.

```python
def run_turn(blocks, handlers):
    # blocks: tool_use blocks as dicts
    # handlers: your functions, keyed by (toolset_name, name)
    outputs = []
    for block in blocks:
        key = (block.get("toolset_name"), block["name"])
        outputs.append(handlers[key](block["input"]))
    return outputs
```

The `input` holds the member's parameters and has no `action` field.

**4. Keep the loop sequential.** Several member calls in a turn are a batch action and must run in order.

**5. Build the results.** Echo `toolset_name` on member results only.